A `user.custom_tool_result` event is one kind of tool result that can deliver `search_result` blocks to an agent in Claude's Managed Agents. Each block holds your text plus its source and title, and each one must include a `citations` field, with `enabled` set to `true`:

```json
{
  "type": "search_result",
  "source": "https://example.com/returns",
  "title": "Return Policy",
  "content": [{ "type": "text", "text": "Items can be returned within 30 days." }],
  "citations": { "enabled": true }
}
```

Repeat the `citations` setting on every block that the tool returns. Even with it in place, `agent.message` events won't include citations.